**Q: I assumed PR Steward's fixes would show up under my name, or on some side branch I'd have to merge. Which is it?**

Neither. PR Steward, the Claude agent that works on GitHub pull requests you open, pushes each fix straight to your pull request's own branch as an ordinary commit. Both the author and the committer on those commits are:

```text
Claude <noreply@anthropic.com>
```

When you scan the pull request's commit list, that identity tells you which commits PR Steward made. The name differs from the one on its comments: on github.com, PR Steward comments as `claude[bot]`, the account of the Claude GitHub App.